**Checking readiness before a release ships**

An engineer who wants to confirm that a service or release is ready to ship can have Claude produce a pre-deployment checklist for it. The request is a slash command with the service or release name typed after it. That command is `/deploy-checklist`, defined by the `deploy-checklist` skill, and it comes with the Engineering plugin in Anthropic's GitHub repository `anthropics/knowledge-work-plugins`, at the path `engineering/skills/deploy-checklist/SKILL.md`.